`/scaffold-commerce-agent` is a command of the commerce-builder Claude Code plugin from anthropics/commerce-agents. It asks about the developer's stack, plays the plan back, and builds the project.

```bash
/scaffold-commerce-agent a shopping assistant for our store
```

From that point, `/add-commerce-flow` and `/author-commerce-evals` continue the work, while `/review-commerce-agent` begins with an agent that already exists. Naming a command is optional, since each one also runs when a request matches its description.